While setting up a ski-resort operations agent on Claude Managed Agents, a developer looks for a way to say in which geography the model's work is computed. He expected a top-level field on the agent and cannot find one.

The setting is `inference_geo`, and it sits one level down. Added to Claude Managed Agents on August 7, 2026, it controls where model inference runs and is set inside the `model` object when the agent is created. It can also be overridden for a single session, so one off-season test run can use a different geo while the agent keeps its own value.

The setting comes under data residency on Claude Platform, the topic that also covers which geos are available and how they are priced.